The `send_to_user` tool, which shows a message to the user mid-task, needs more than a definition. Claude Fable 5 rarely calls it unless the system prompt includes an instruction to do so. Pair the tool with elicitation language, meaning text that tells the model when to make the call:

```text
Between tool calls, when you have content the user must read verbatim (a partial deliverable, a direct answer to their question), call the send_to_user tool with that content. Use send_to_user only for user-facing content, not for narration or reasoning.
```